**Who is Claude Models on Google Cloud (Anthropic managed) meant for?**

It is built for customers who want day zero access to all beta and generally available Claude Platform features. In practice, new features and betas ship on the offering the same day they go live on the native Claude Platform. Anthropic says it is best for customers who want full Claude Platform feature parity, accessed through Google Cloud. Choosing it means that Anthropic operates the service and acts as the data processor, while authentication uses Google Cloud IAM credentials and billing comes through a single Google Cloud invoice.